**Q: What comes back from `run_eval`, and how do I view it?**

In the Python eval pipeline from the Claude Academy course "Building with the Claude API", `run_eval` runs each test case in a dataset through Claude and returns an array with one object per test case. Each object has three keys:

- `output`: Claude's complete response.
- `test_case`: the original test case that was processed.
- `score`: the evaluation score, which is hardcoded to 10 until you add real grading logic.

To read the results, print them as indented JSON:

```python
print(json.dumps(results, indent=2))
```

In that line, `results` is the value returned by `run_eval(dataset)`. Each response appears in the same object as the test case that produced it.